The monthly bill for Claude Code arrives as one number, and a finance analyst at a media company can't tell whether the mobile team or the data team drove it. Some requests go to one provider and some to another, which muddies the picture further. He would also like to cap spending before it happens.

An LLM gateway, a service the company runs between Claude Code and its providers, covers these needs. It can attribute usage by developer or team regardless of which provider serves the request. It can enforce budgets and rate limits in one place. It can also log every model request for compliance.

For per-person attribution, the administrators issue each developer their own gateway credential during rollout. The gateway product itself is deployed by following its own documentation, and the company is responsible for operating it.